To track which dealership a Claude call came from, an auto-parts lookup assistant writes the dealer's name into its own logs and sends Amazon Bedrock nothing about it. The team is about to route qualifying dealerships to an AWS account set up so that their requests aren't retained, and assumes routing is the only change.

One more change is needed. Offering zero data retention (ZDR) to end customers relies on user profiles, and on Amazon Bedrock each request in the ZDR account carries that end customer's user profile ID in the request body. A call made for one dealership includes that dealership's ID, and a call for another includes its own.

The profiles are held in the Anthropic organization that the AWS account was linked to. Move the traffic only after the Anthropic account team confirms that ZDR is on, and move only eligible end customers.